To map the ways an upcoming earnings report could play out, Claude can lay out a bull case, a base case and a bear case, giving each a revenue figure, an EPS (earnings per share) figure, a key driver and a stock reaction. Every case then has to answer what must happen in operations, which remarks from management would indicate it, and how the shares moved on similar past prints. This three-row table and its follow-up questions are the scenario analysis step of the earnings-preview skill in Anthropic's anthropics/financial-services repository.